The Taktile connector for Claude supports authoring work on decision logic in Taktile, the financial-services platform for automated decisions. According to its Claude marketplace listing, a user can build and edit draft decision logic, and that logic can include AI steps. The same capability covers schemas and test data, which the user can also build and edit. The listing describes this work as applying to decision logic in draft form.